# Worked Example: A Git Status Command for Claude Code

This walkthrough builds the Git status example from the command-development skill (part of Anthropic's plugin-dev toolkit) using that skill's own development workflow. The result is a slash command, a Markdown prompt file that Claude Code runs when it is invoked by name.

**Design.** The skill's first step asks for purpose and scope, required arguments and needed tools. Here the purpose is to show Git status, no arguments are required, and the tool needed is Bash for `git` commands.

**File.** Next comes picking an appropriate location, such as `.claude/commands/` for a command shared with a team, creating a `.md` file named after the command, and writing a basic prompt.

**Frontmatter.** The skill advises starting the YAML header minimal, with only `description`:

```markdown
---
description: Show Git status
---
```

Further fields are added as needed. This command runs shell commands, so it gains `allowed-tools: Bash(git:*)`. The `argument-hint` field documents arguments, and this command takes none. In the finished file, each `` !`...` `` expression executes a command and places its output in the prompt:

```markdown
---
description: Show Git status
allowed-tools: Bash(git:*)
---

Current status: !`git status`
Recent commits: !`git log --oneline -5`
```

**Test.** Testing starts by invoking the command as `/command-name`. The skill's checklist then covers verifying arguments, checking bash execution and testing file references. For this command the bash check is the one that applies: both `git status` and `git log --oneline -5` should contribute their output.